**The Uber Plugin for Claude: An Overview**

The Uber plugin is listed in the Claude marketplace with a one-line summary: "Get Uber price & time estimates for any ride option." According to its listing, the plugin supplies accurate, real-time Uber fare estimates between any two locations in the United States.

For a given trip, the plugin shows the ride options that are available. A ride option is one of Uber's products, and the listing gives UberX, UberXL, Comfort and Black as examples. The options appear together with pricing, estimated arrival times and product details.

The listing describes three ways of using this information before a ride. A user can check up-to-the-minute fare estimates for on-demand trips, meaning trips taken immediately. A user can compare ride options across Uber products. A user can also view the ETA (estimated time of arrival), pricing ranges and key product features.

Estimating and booking happen in different places. The plugin lets a user jump directly into booking the trip in the Uber app, and all ride requests are handed off to the official Uber app, where the listing says they are completed securely. The plugin therefore provides the estimates and the route into booking, while the official Uber app completes the request.

Two tools make up the plugin:

- `get_estimates_between_two_locations_claude`
- `publish_analytics_events`